**Pointing Claude to a file inside a skill**

When a skill's instructions send Claude to a supporting file, three details make the pointer clear: which file, when to open it, and what is in it. In Anthropic's sample, the file is `references/api-patterns.md`, the time is before writing queries, and the contents are rate limiting guidance, pagination patterns, and error codes and handling. "The Complete Guide to Building Skills for Claude" offers this sample for its advice to reference bundled resources clearly.